Somewhere in a long run, an agent that checks ferry timetables picked up a wrong departure time. The developer is following the Claude Managed Agents session through `ant beta:sessions connect`, the `ant` CLI's live terminal view, and needs to see what the tools returned earlier.

Ctrl+O toggles detail in that view: tool inputs and results, token usage, and status events. To have the detail expanded from the start, she adds `--verbose` or `-v`:

```sh
ant beta:sessions connect sesn_011CZkZAtmR3yMPDzynEDxu7 -v
```

PgUp and PgDn scroll through the transcript. Scrolling up pauses following, so new output does not pull her away from the tool result that she is reading. When she has found the bad value, End resumes following the live session. If the view seems frozen after she has scrolled up, that pause is the first thing to check.